A QA team has Claude Opus 5.6 write exhaustive test plans and wants to save progress to its own database each time the output stops. The team's HTTP client also gives up on any request after a fixed time.

Resumable Messages, in beta on the Claude API, offers two routes. The SDK can resume automatically and return the output of all the requests as one response. The manual route suits a team that wants to handle each pause: send the `resumption-2026-10-08` header and `"resumption": {"type": "enabled"}` on the first request, then return each paused response's token until the turn ends. The client's time limit matters on both routes. If the client caps the duration of a whole request, that timeout should equal or exceed the server timeout, so that the client is still waiting when the response arrives.